Summarized messages, in on-demand compaction (Claude API beta, header `compact-2026-09-04`), are the messages that the returned `compaction` block replaces, and the application has to delete them. Leaving them in has two possible outcomes. Any that precede the block make the request fail with a 400 error, `compaction_block_misplaced`. Any that follow the block can go through with no error, and the API sends them to Claude a second time. On models with preserved thinking, that second case also invalidates the thinking already in those messages and the thinking after them.